The review level is a setting in Claude Code Review, the feature that reviews GitHub pull requests for a Claude organization. It determines how thorough each review is, and greater thoroughness comes at a higher cost. An Owner or Claude Ship admin picks a single default level for the whole Claude organization under Organization settings > Claude Ship on claude.ai. Individual repositories can be given a level of their own that overrides this default.